The Rollback Plan in the change-request skill of Anthropic's Operations plugin is a step-by-step plan for reversing a change if that becomes necessary. It has three parts: a trigger saying when to roll back, steps saying how, and verification saying how to confirm the rollback worked. The template shows it this way:

```markdown
### Rollback Plan
[Step-by-step plan to reverse the change if needed]
- Trigger: [When to roll back]
- Steps: [How to roll back]
- Verification: [How to confirm rollback worked]
```